**Why does `msg.result` work fine in my Python Agent SDK code while `config.budget_tokens` doesn't? They both come from SDK classes.**

The Claude Agent SDK for Python defines its types in two different ways, and they behave differently at runtime.

Some classes are decorated with `@dataclass`. `ResultMessage`, `AgentDefinition` and `TextBlock` belong to this group. They are real object instances, so you read their fields as attributes.

Other classes are defined with `TypedDict`, including `ThinkingConfigEnabled`, `McpStdioServerConfig` and `SyncHookJSONOutput`. At runtime these are plain dictionaries, so their values are read by key.

```python
msg.result                # dataclass: attribute access
config["budget_tokens"]   # TypedDict: key access
```

Your `config` is the second kind, so replace `config.budget_tokens` with `config["budget_tokens"]`.